A `pause_turn` response from the Claude API never has a client `tool_use` block waiting for your code. Its last block may be a `server_tool_use` call that the API has not run yet, and you continue by re-sending the assistant content unchanged with the same tools. Requests that enable Resumable Messages (beta) continue with the resumption token. In the Python SDK:

```python
if response.stop_reason == "pause_turn":
    continuation = client.messages.create(
        model="claude-opus-5-6",
        max_tokens=4096,
        tools=tools,
        messages=[*messages, {"role": "assistant", "content": response.content}],
    )
```